Beta Service is the status of Sign in with Claude, the Claude Platform feature for logging in to an application with a Claude account. The term means prerelease software, provided under the developer's agreement with Anthropic (such as the Commercial Terms of Service) and the Service Specific Terms. During the beta, the feature's endpoints, parameters and behavior can change, and it might not be suitable for production use.